# Worked example: three obstacles while saving EFS storage settings

Priya is an Organization Admin on Claude Platform. Her organization uses Enterprise Frontier Safeguards (EFS, in beta) and has connected an Amazon S3 bucket as customer-owned storage. On the workspace's **Data retention** page in the Claude Console, she selects the bucket under both **Sealed Safety Data storage** and **Safety Case and Transcript storage**, then saves.

**First attempt.** The error says that Enterprise Frontier Safeguards needs Anthropic Human Review off. The save has changed nothing, which would also be true had the message said that Anthropic doesn't offer Human Review of data in your own storage. Priya checks the two requirements. The organization needs Anthropic's approval to turn off Anthropic Human Review, and its own policy must not require that review. A policy requiring it could make the **Enterprise Frontier Safeguards** card show **Ineligible**, and an admin would have to change it. Her organization has no such policy but lacks the approval, so she accepts the terms. Had the terms not been offered, she would have asked her Anthropic account team. Had neither cause applied, she would have reloaded the page and saved again.

**Second attempt.** This time the error says only that workspace settings failed to update. The handling matches that for an error saying Anthropic can't check the bucket's setup: confirm that the bucket is still selected under both storage settings, and save again.

**Third attempt.** The same error returns, so Priya contacts her Anthropic account team. She also wants to save the **Sealed Safety Data storage** setting alone. On Claude Platform, that means selecting **Not copied to your storage** under **Safety Case and Transcript storage**, provided that the page offers the choice. If it doesn't, that request also goes to the account team.